**Q: I assume the guy who made Respiro was already a developer who just picked up Claude Code to go faster. Right?**

No. Kostiantyn Vlasenko was a project manager, based in Kyiv and working at Mythical Games, with a decade of experience in that role. According to Anthropic's May 1, 2026 profile, he had never shipped a line of code until February 2026. That was when he decided to build a project for the Built With Opus 4.6 Claude Code Hackathon. He built Respiro, an iOS stress management app, using Claude Code, and he did it with no team and no programming experience.